**Limiting what Claude can do in a connector during a Cowork session**

Once a Claude Cowork session runs in **Automatically approve** (Auto) or **Skip all approvals** (Skip), the chosen mode covers your connectors too. To decide connector by connector what Claude is able to use, set tool permissions. Marking a tool **Needs approval** doesn't guarantee a prompt in every mode, though. In **Skip all approvals**, tools with that setting run and Claude doesn't ask first, so the label gives no checkpoint there.